# Content blocks in the Model Context Protocol (schema 2026-07-28)

The Model Context Protocol (MCP) schema, version 2026-07-28, defines `ContentBlock` as a union of five types: `TextContent`, `ImageContent`, `AudioContent`, `ResourceLink` and `EmbeddedResource`. Each one carries a `type` field with a fixed string value. Two of the five hold media directly, and they share the same layout.

`ImageContent` is an image provided to or from an LLM. Its required fields are `type`, set to `"image"`, `data`, which holds the base64-encoded image, and `mimeType`. It may also carry `annotations` (optional information for the client about how an object is used or displayed) and `_meta`.

```json
{
  "type": "image",
  "data": "<base64>",
  "mimeType": "image/png",
  "annotations": {
    "audience": ["user"],
    "priority": 0.9
  }
}
```

`AudioContent` is the counterpart for sound: audio provided to or from an LLM. Here `type` is `"audio"` and `data` is the base64-encoded audio. The `mimeType` field is again required, and `annotations` and `_meta` are again optional.

```json
{
  "type": "audio",
  "data": "UklGRiQAAABXQVZFZm10IBAAAAABAAEARKwAAIhYAQACABAAZGF0YQAAAAA=",
  "mimeType": "audio/wav"
}
```

Neither media block may omit `mimeType`. Stating the type does not ensure that it is accepted everywhere, because different providers may support different image types and different audio types. A block labelled `audio/wav` or `image/png` is correctly formed, yet support for that format is a separate question that depends on the provider.